# Troubleshooting: a federation profile works on one machine and not on another

**Symptom.** A developer copied a Workload Identity Federation profile (a named configuration file that the Claude SDK and the `ant` CLI read) from a Mac to a Windows machine. The Claude SDK does not pick it up there.

**Check 1: the directory.** The Claude SDK looks for its configuration directory at `$ANTHROPIC_CONFIG_DIR` first. After that, the location depends on the operating system: `~/.config/anthropic` on Linux and macOS, and `%APPDATA%\Anthropic` on Windows. Place the profile under the Windows path, in `configs/<profile>.json`, or point `ANTHROPIC_CONFIG_DIR` at the folder that holds `configs`. If that variable is already set, it takes priority over the operating system's location.

**Check 2: the name.** Having a file called `production.json` doesn't make it active. The name is taken from `$ANTHROPIC_PROFILE` if that is set, otherwise from the single line in `<config_dir>/active_config`, and otherwise it is `default`. On a machine with neither the variable nor the file, the SDK looks for a profile named `default`, so `production` goes unused.

**Check 3: typos.** When `ANTHROPIC_PROFILE` names a profile that is missing, the Claude SDK reports an error. It does not move on to the next credential source.

**Claude Code and the Claude Agent SDK.** Both tools resolve the active profile name in the same order as the Claude SDK and the `ant` CLI. Once the right federation profile is active, it authenticates them as well, and neither needs additional setup.